**Do I have to look up the passage myself to show it in a tooltip?**

*Hi all! My chat app passes knowledge base articles to Claude as `search_result` blocks, and I want a hover card with the supporting text. I'm also a bit nervous that returning quotes will eat into output tokens.*

The passage is already in the response. Each `search_result_location` citation from the Messages API has a `cited_text` field, a string with the complete text of the cited blocks. It equals `content[start_block_index:end_block_index]` from the search result you sent, joined together, so your hover card can display it directly.

On the token worry, `cited_text` is not counted toward output tokens. Its length depends on how you chunk your content: large text blocks give long tooltips, and small blocks give short ones.